**Keeping files across a paused turn**

Files that a turn is working with need to stay available when the turn pauses at the server-tool iteration limit and continues in a second Claude Messages API request. Resending the assistant content and the tools is the base of that request, and one more value preserves the files. Check whether the paused response names a container, as used by the code execution tool, and if it does, pass its ID back. The value comes from the `container` field of the `pause_turn` response.